Some text about a new plugin travels in the request form, and some is taken from the plugin's own files. When a Claude Enterprise organization creates a plugin through the Plugins API, the uploaded files supply `name`, `display_name`, `description` and `manifest_version`, and the form has no fields for them. A message such as "First release", meant for people reading the version history in claude.ai, is sent separately and comes back on the version. That message may run to 5,000 characters, is optional, and belongs in the `release_notes` field of `POST /v1/organizations/plugins`.